An image content block in the beta Claude Messages API has `type: "image"` and a `source` field that says where the image comes from. Three kinds of source are accepted: a base64 source, a URL source and a file source. The URL kind uses `type: "url"` with a `url` string, and the file kind uses `type: "file"` with a `file_id` string.

```json
{"type": "image", "source": {"type": "url", "url": "https://example.com/photo.png"}}
```